**How long Claude Science request logs are held on Team and Enterprise plans**

Content flagged by automated trust and safety systems, or subject to a legal requirement, can be retained longer than ordinary requests. This rule comes from Anthropic's commercial data retention policy, which covers the model-call logs Anthropic keeps of requests the Claude Science desktop app sends to Claude. For Team and Enterprise organizations, data received from the app is encrypted both in transit and at rest, and the agreement under which Anthropic processes it is the Data Processing Addendum. The desktop app has since closed, on December 16, 2026, or January 8, 2027 for Enterprise.